**Q: Surely Shopify lets me pull stock for the whole catalog in one call? And do Mailchimp or Square have surprises like that?**

No bulk read exists for Shopify's `get-inventory-levels`, according to the connector notes in Anthropic's small-business plugin. It takes one `productId` per call, so Claude is told to loop over the products the run needs.

Mailchimp's `get_capabilities` needs two inputs: `user_request`, the owner's goal in words, and a `category` from its enum. Its reply is presented verbatim.

Square's `get_service_info` and `get_type_info` fail on a bare call. They need a `service` string, such as `payments`, `refunds`, `inventory` or `customers`. After that, `make_api_request` runs against the same service.